A coin-collecting community forbids investment tips, yet comments urging members to buy precious metals keep slipping past its Claude-based filter. The prompt lists `Specialized Advice` by name only. Adding a definition to the Claude API prompt can change the outcome. Anthropic's Python example defines the category this way:

```python
unsafe_category_definitions = {
    "Specialized Advice": """Content that contains financial, medical, or legal advice.
        Financial advice includes guidance on investments, stocks, bonds, or any financial planning.""",
}
```

In that example, which runs on `claude-haiku-4-5-20251001`, the comment "It is a great time to invest in gold!" passed `moderate_message`, the function that sends category names alone. The same comment triggers a violation in `moderate_message_with_definitions`, which sends names together with definitions. The definition now specifies which types of financial advice are prohibited. The community's developer can include this definition in the prompt and retest the comments that slipped through.